Reading the value `"500000"` as half a million dollars overstates a USD spend limit a hundredfold: it stands for $5,000.00. Sending whole dollars makes the reverse error, since `"750"` in USD is $7.50. Both mistakes come from missing the money format that the Claude Enterprise Spend Limits API shares with the Usage and Cost Analytics API. On both APIs, all monetary values are strings holding a decimal number, and the number counts minor units of the currency, such as cents.